Claude Managed Agents is marked "Not available" for citations, the Claude Platform feature that returns the exact document passages behind each claim in a response. The Messages API is where citations work: its status for the feature is Available, and it covers all models. A developer who needs cited answers therefore sends a Messages API request with a `document` content block and enables `citations` on that block. The same need cannot be met by running the task in Managed Agents.